`claude mcp add` is the command that registers Asana's V2 MCP server with Claude Code during manual setup of the Asana plugin:

```bash
claude mcp add --transport http \
  --client-id YOUR_CLIENT_ID --client-secret \
  --callback-port 8080 \
  asana https://mcp.asana.com/v2/mcp
```

`YOUR_CLIENT_ID` is a placeholder for the Client ID of the user's Asana OAuth app. The plugin's README says to run this in the terminal and not inside a Claude prompt, because the secret is entered at a hidden prompt.